**Q: We've found our slowest stage and chosen a fix. What now? A colleague floated running a workshop.**

You're at Step 3 of Anthropic's article "The path to an AI-native SDLC": fix the bottleneck you picked. Apply your solution to one real change, using your own code and controls. The step ends with that change in production, so you can compare results to your baseline. A workshop where the team builds a feature together is one option. Start preparations early, because some take longer than the workshop, and check them together two days beforehand. If documents or test cases are missing at that point, the article advises changing the use case, since there won't be time to create them during the workshop.